A headless video conferencing bot, one that can capture or inject raw media, record to the cloud, stream live or transcribe in real time, can be built on Linux in C++. The Zoom plugin for Claude, found in the partner-built folder of Anthropic's knowledge-work-plugins repository, says in its `video-sdk/linux` skill that the library enabling all of these uses is the Zoom Video SDK for Linux.